`waypoints/02_protocol_metadata.json` and `waypoints/intervention_metadata.json` are the two metadata files that Step 5 (Concatenate Final Protocol) of the clinical-trial-protocol skill in anthropics/healthcare updates. In the first, step 5 is marked complete and the final file path is added. In the second, step 5 is marked complete. The protocol metadata file receives fields such as these:

```json
"protocol_status": "complete",
"final_protocol_file": "protocol_complete.md",
"step_5_status": "completed",
```